**Turning a download response into a file on disk**

Route sheets for a moving company come from an agent, and the developer has reached the last step. She has a file ID and has made the download call, but what came back is a response object, not bytes she can write.

In the TypeScript SDK for Claude Managed Agents (beta), `client.beta.files.download(f.id)` returns a response. Its bytes are read with `resp.arrayBuffer()`, wrapped in a `Buffer` and saved with `fs.writeFileSync`. Here `f` is a downloadable entry from `client.beta.files.list` scoped to the session, and `outDir` is an existing directory:

```typescript
import fs from "fs";

const resp = await client.beta.files.download(f.id);
const buffer = Buffer.from(await resp.arrayBuffer());
const outPath = `${outDir}/${f.id}`;
fs.writeFileSync(outPath, buffer);
```

Both the download and `arrayBuffer()` are awaited. `outPath` is built from the file ID because `f.filename` is untrusted and must not be used as a path.